An operations lead needs to know whether the figures on screen were really refreshed, and whether colleagues can already see them. The command-center rules of the Claude for Manufacturing plugin cover both. A skill may say it "updated" a dashboard only when the publish call returned a URL in that same run, as in "Updated Fairview: Operations Command Center, `<url>`. Private to you until you share it." In any other case the page was offered in the conversation, and the skill must say so: "Here is the Operations page for 8 September; save it over yesterday's." The reason given is that a plant person who believes a false "updated" claim will stop checking. As for colleagues, the dashboard is private until the user shares it. No skill shares it, and no skill says it is shared.